Before porting a Claude integration to a new platform, check where its `cache_control` field sits. If the field is at the top level of the request body, the code relies on automatic caching, where the system chooses the cache breakpoint. That form runs everywhere with one exception, and on that exception the request fails outright with status 400. The exception is Amazon Bedrock (`bedrock-runtime`). The fix is to remove the top-level field and mark individual content blocks with `cache_control` instead, the approach known as explicit cache breakpoints.